A volunteer maintainer of an open-source astronomy library needs to change the file that tells GitHub how to build and test the project. He asks whether Anthropic planned to let its assistant edit that kind of configuration as well as ordinary source code.

The Claude Code GitHub Action roadmap to `v1.0`, kept as ROADMAP.md in anthropics/claude-code-action, planned an item called "Ability to modify workflow files". Its aim was to let Claude update GitHub Actions workflows and other CI configuration files, meaning the files that define a project's continuous integration checks. The maintainer's build file falls under that description. Since the roadmap dates from the action's beta and lists its items in no necessary priority order, the entry records an intention, and the document warned that the plan could change.